An office administrator at an architecture firm keeps a spreadsheet of the add-ons that staff use with Claude. A colleague who stocks the office kitchen wants to add a grocery delivery one, and the administrator needs to fill in the column that records, by exact name, which functions it brings.

The add-on is the Instacart plugin in the Claude marketplace, and its listing has a "Tools" heading that gives the answer. Tools are the named functions that a plugin provides. Instacart provides two:

- `cart`
- `search_products`

She copies both names as written, in lowercase, with the underscore in `search_products`. For the column on purpose, she uses what the Instacart listing says the plugin does: finding nearby stores, checking product availability, and turning meal ideas and recipes into delivered groceries.